`files.get` is the IAM permission for reading an individual file on Claude Models on Google Cloud (Anthropic managed). Its reach covers the file's metadata, through `GET /v1/files/{file_id}`, and also the file's content, through `GET /v1/files/{file_id}/content`. Since the predefined Admin, User and Viewer roles each hold it, `roles/claude.viewer` is able to download files.